Managing the groups themselves in Zoom Phone's shared line group API takes five OAuth scopes. A new group is created with `phone:write:shared_line_group`, fetched with `phone:read:shared_line_group`, changed with `phone:update:shared_line_group` and removed with `phone:delete:shared_line_group`. Groups are listed with `phone:read:list_shared_line_groups`. Each scope ends in `:admin` or `:master`. These mappings come from the Shared Line Group table in `granular-scopes.md`, the OAuth reference of the Zoom plugin in anthropics/knowledge-work-plugins.